**Q: Experienced shell user here. How does Blast Radius detect dangerous commands, and what gets past it?**

Blast Radius, the Claude Code mod that holds risky Bash commands, reads the command text and doesn't parse shell fully. According to its README, these aren't caught:

- `$(...)`, aliases, `eval` and `bash -c "..."`
- `xargs rm` and `find -delete`
- scripts that call `rm`
- wrappers such as `timeout 5 rm`, `doas rm`, `time -p rm` or `env -i rm`

A deletion written in any of those forms isn't held. The mod also errs in the other direction: a few harmless commands are held too, such as a commit whose message contains `; rm -rf`.